At live charity auctions, an app built on Claude Opus 4.6 writes a detailed description of each lot while the auctioneer introduces it. The text is good, but bidding often closes before it finishes appearing, and the developer doesn't want to move to a different model.

Fast mode addresses output speed on the same model. It launched on February 7, 2026 as a research preview for Claude Opus 4.6 and is controlled through the `speed` parameter. It was reported to generate output tokens significantly faster, up to 2.5x as fast.

Two conditions came with the launch. Fast mode carried premium pricing, so the developer would weigh the extra cost against the value of descriptions arriving in time. Access at launch also went through a waitlist, which meant joining it before the feature could be used.